A rule that earns credit on one bar exam can be marked wrong on another, so practice questions have to fit the exam a student will actually sit. Two separate matters decide that fit: which exam structure the student's jurisdiction administers, and where its own rules part from the majority rule or the Uniform Bar Exam default. This split comes from `bar-prep-questions`, a skill in the Law Student plugin of Anthropic's claude-for-legal repository on GitHub. Students run it as `/law-student:bar-prep-questions`, and it describes the bar as a family of exams.